**I've had generators hand me code that didn't even compile. Does `/new-sdk-app` check its work before it says it's done?**

The command requires it. The agent-sdk-dev plugin's `/new-sdk-app` instructions for building a Claude Agent SDK application tell Claude: "DO NOT consider the setup complete until the code verifies successfully". What verification means depends on the language.

For TypeScript, Claude runs the type checker:

```bash
npx tsc --noEmit
```

It must fix all type errors, make sure imports and types are correct, and proceed only when type checking passes with no errors. For Python, the check consists of verifying that the imports are correct and looking for basic syntax errors.